Anthropic's Clinical Trial Protocol skill includes an NIH/FDA protocol template whose Section 5.5, on recruitment and retention, suggests listing the types of recruitment strategies planned for the trial. Its examples are patient advocacy groups, a national newspaper, local flyers and social media. The template asks only for the types of strategy, and it states that "specific names of where advertisements may be planned are not needed."